A Python or TypeScript developer adding browser automation to a Claude API application doesn't have to begin by writing code that processes every browser tool call manually. Both SDKs offer a ready starting point that works with the tool runner (the SDK's beta helper for executing tool calls): the browser toolset class. That class is in beta, and it's the suggested first choice in these two languages for the browser use tool.